**`/usage` behind a Claude apps gateway**

The `/usage` command in Claude Code gained spend figures in version 2.1.319 for developers who work behind a Claude apps gateway and have no spend limit. It shows three periods: today, this week and this month. The figures depend on the gateway's version, which must be 2.1.319 or later.